**Detecting HD availability in a Zoom web app**

Knowing whether HD features can run takes one line of JavaScript feature detection in an app built with the Zoom Meeting SDK for Web:

```javascript
const hasHD = typeof SharedArrayBuffer === 'function';
```

The value is true when the page exposes `SharedArrayBuffer`, the capability that HD features such as 720p video sending depend on and that calls for COOP/COEP headers. This check is the one recommended for HD detection by the browser-support reference of the partner-built Zoom plugin for Claude.